**Q: My provisioning job only creates things through the Claude Tag API. Must I add read access just to see what it created?**

No. In the Claude Tag API, which is in beta for Claude Enterprise organizations only, the response to a change holds the changed resource. That is true even when the Enterprise Admin API key has `write:claude_tag` and nothing else, so your job can take what it needs from the response to its own request.

The limit appears when the job wants to fetch something separately. `write:claude_tag` doesn't grant reads: it covers `POST` and `DELETE` endpoints only. Any `GET` request, such as looking at the resource again later, needs the `read:claude_tag` scope.